Getting deeper reasoning out of Claude Code can be done in two ways. The general control is the effort setting. For just one turn, with effort left untouched, put `ultrathink` in the prompt. Phrases such as `think hard`, `think harder` or `be thorough` won't lift effort to a higher level; Claude reads them as normal prompt text, and they only nudge it inside the setting already in place.